`AnthropicBedrock` is the Python SDK client for Claude Managed Agents on Amazon Bedrock (beta). It directs Managed Agents requests to `https://bedrock.{region}.amazonaws.com/anthropic`. The constructor can be called with no arguments, as the client locates credentials through the default AWS credential chain.

```python
from anthropic import AnthropicBedrock

client = AnthropicBedrock()
```